Your organization's policy can keep a workspace on its customer-owned bucket in Enterprise Frontier Safeguards (EFS, in beta) until you change that policy. The block looks different in each tool. In the Claude Console, you can't select the **Anthropic managed** card on the workspace's Data retention page, so change the policy for new workspaces first. In the Admin API, the request that detaches the bucket can return `workspace_policy_violation` when the policy requires customer-owned storage or requires Anthropic Human Review to be off. Change the policy before you send the detach.